**`message-threads-2026-08-12`**

`message-threads-2026-08-12` is the beta header for message threads, the Messages API feature that keeps a conversation on the server for a short time. Code that uses the SDK thread helper doesn't set it by hand, because the helper attaches the header to every request that uses the thread. The helper also picks the request type. Turn one creates the thread, and each later turn continues it with only the new messages, omitting `system` and `tools`. Threads are in beta on the Claude API, Claude Platform on AWS, Claude Models on Google Cloud (Anthropic managed), and Microsoft Foundry.